Results from Claude's Message Batches API, which processes Messages API requests asynchronously, stay available for 29 days. The period is counted from the creation of the batch, not from the moment processing ends. An application should retrieve a batch's results inside that window and store whatever it needs to keep for longer.